A case that runs too long, a response from an unexpected model, a failed case, or an edited harness file can each undermine an eval of a Claude app. The Claude API skill's runner template already carries a matching protection for these: a per-case wall-clock ceiling, a served-model assertion, a failure sidecar and a harness-integrity gate, along with jittered backoff. Developers get all five by starting from `shared/evals/report/runner-scaffold.mjs`.